A team lead tidying up old records finds a duplicate supplier entry, a risk logged by mistake and some outdated supporting material. He would like to know which of these can be removed through Claude.

Four of the 24 tools in the Drata plugin for Claude are delete tools: Drata_deleteEvidence, Drata_deleteEvidenceArtifact, Drata_deleteRisk and Drata_deleteVendor. By name, the duplicate supplier corresponds to Drata_deleteVendor and the mistaken risk to Drata_deleteRisk. Evidence has two separate delete tools, one for evidence and one for an evidence artifact, so he should decide which of the two he means to remove. The Claude marketplace listing at claude.com/marketplace/plugins/drata shows no other delete tools. Controls, for example, have Drata_createControl but no matching delete tool on the listing.